**Review questions on the beta organization Analytics API**

These questions cover types in the Analytics reference for the Claude API's beta organization endpoints.

**Which object is the per-day entry in the /summaries response?**
It is `BetaAnalyticsSingleDayActivitySummary`.

**Where is the number of web searches recorded?**
The `BetaAnalyticsServerToolUse` object has a number field, `web_search_requests`, which counts the web search requests made.

**How many service tier values exist, and what are they?**
There are six in `BetaAnalyticsServiceTier`. They are `"standard"`, `"batch"`, `"priority"`, `"priority_on_demand"`, `"flex"` and `"flex_discount"`.

**How is a project's creator identified?**
`BetaAnalyticsProjectCreatorActor` describes the user who created the project, using that user's ID and email address.

**What holds a project's daily activity, and how can chat project activity be grouped?**
`BetaAnalyticsProjectActivity` contains per-project activity data for a given day. `BetaAnalyticsProjectGroupBy` offers two dimensions for chat project activity, `"rbac_group_id"` and `"user_id"`.

**Which object shows one skill's activity in Claude Code on a given day?**
`BetaAnalyticsSkillClaudeCodeMetrics` does. Its counterparts for the same single-skill, single-day view are `BetaAnalyticsSkillChatMetrics` for Claude.ai and `BetaAnalyticsSkillCoworkMetrics` for Cowork.

**Which skill metrics object is broken out by Office product?**
`BetaAnalyticsSkillOfficeMetrics` holds Office Agent activity metrics for a single skill on a given day, broken out by Office product.